An engineer at a freight brokerage is writing a Python job that summarizes carrier emails with Claude. The Claude API key he was handed is not tied to a single workspace, and he needs the job's requests to state which workspace they are for.

For a key that is not scoped to one workspace, the Anthropic Python SDK names the workspace through a header called `anthropic-workspace-id`. It goes in the client's `default_headers` argument, a dictionary of headers set when the client is constructed:

```python
import anthropic

client = anthropic.Anthropic(default_headers={"anthropic-workspace-id": "wrkspc_..."})
```

The value is the workspace's identifier, shown here as the placeholder `wrkspc_...`, which he replaces with the real one. No `api_key` argument appears in this call, so the key itself still comes from the environment, for example from `ANTHROPIC_API_KEY`.